**Quick check on MCP tool names in Claude Code plugins: it's a double underscore between every part, right?**

No. In the format `mcp__plugin_<plugin-name>_<server-name>__<tool-name>`, the plugin name and the server name are joined by a single underscore, and a double underscore comes before the tool name. The MCP (Model Context Protocol) tool-usage reference in the plugin-dev toolkit gives two illustrations:

```
mcp__plugin_asana_asana__asana_create_task
mcp__plugin_myplug_database__query
```

The first belongs to an Asana plugin whose server is also named `asana`, which is why the word appears twice before the tool `asana_create_task`. The second comes from an example custom plugin called `myplug`, with a server called `database` and a tool called `query`.